At an architecture studio, a partner starts an unplanned call that nobody looked up in the dashboard beforehand. Ingrid, the office manager, wonders whether its activity will be dropped. In the Zoom plugin's meeting dashboard example (anthropics/knowledge-work-plugins), it is kept. The webhook handler identifies the meeting from the event, looks for a stored record, and builds a minimal one when the meeting wasn't pre-fetched through the REST API.

```javascript
const meetingId = String(payload.object.id);

let meeting = meetings.get(meetingId);
if (!meeting) {
  meeting = {
    id: meetingId,
    topic: payload.object.topic,
    participants: [],
    events: [],
    tracking_status: 'webhook_only'
  };
  meetings.set(meetingId, meeting);
}
```

The ID is converted to a string and used as the lookup key. The new record holds only the id, the topic and two empty arrays. Its `'webhook_only'` marker sets it apart from pre-fetched meetings, which are marked `'active'`.